**Q: Do auto mode's safety checks in Claude Code eat into my usage?**

That depends on your plan or account. In auto mode a classifier model reviews actions instead of you, and Claude Code's own classifier requests count toward token usage on Enterprise plans. They count as well on accounts that use the Claude API, Claude Platform on AWS, Amazon Bedrock, Google Cloud's Agent Platform, or Microsoft Foundry.

On Pro, Max, Ultra, and Team plans, some of Claude Code's own classifier requests can count toward your usage limits. Updating to the latest version of Claude Code can reduce how much of that happens on those four plans.